**Is February 16, 2027 guaranteed, or could we lose the built-in Auto mode check sooner?**

It can end sooner for some organizations. If your LLM gateway forwards requests to the Claude API, Anthropic can end Claude Code's built-in safety check early for your organization's Code sessions in Claude Desktop.

Code then either asks the user to approve actions that need a review or refuses them, in cases such as these:

* **Server-side Auto mode checks** is off.
* The session would have switched to the built-in check because no result came back or the request for the provider's review was refused.

Tasks and scheduled tasks in the Claude tab aren't affected, nor are sessions where the provider says it doesn't run the review or has turned it off.